**Why an MCP authorization extension may not work with a given client**

Not every Model Context Protocol (MCP) client can use machine-to-machine authentication or access managed through an enterprise identity provider. Those capabilities come from extensions that stay inactive unless the client explicitly supports them, and clients differ in what they support. The rule applies equally to OAuth Client Credentials and to Enterprise-Managed Authorization, neither of which is ever on by default.